**Q: We used Anthropic's Terraform file for our S3 bucket, and someone changed the default key. Can I edit the roles to match and register again?**

This is customer-owned storage for Enterprise Frontier Safeguards (beta) on Claude Platform.

**A:** There's no supported path for that. Anthropic's Terraform file and its CloudFormation template both configure the IAM roles for a single encryption key, and neither offers a supported way to switch to another. The procedure for changing keys is meant for roles you created with your own tooling. Also look at your role names. If they're fixed names such as `anthropic-efs-ingest`, don't register that same bucket a second time. Create a new Amazon S3 bucket using the setup file instead.